To break a financial variance into the drivers behind it, with a narrative explanation and a waterfall analysis, a Claude Cowork user with the Finance plugin runs `/variance-analysis`. When the need is the statements themselves (income statement, balance sheet and cash flow) compared period over period with variance analysis included, the Finance plugin skill to run is `/financial-statements`.